A developer working with Managed Agents (beta) on the Claude API may want to see which versions exist for a particular agent. That list comes from sending an HTTP `GET` to the agent's path with `/versions` appended, so the full route is `/v1/agents/{agent_id}/versions`. The operation behind this route is named List Agent Versions.